The billing positions in a mixed-TTL Claude prompt cache request can all coincide. `A` marks the last cache hit, `B` the last 1-hour `cache_control` block after `A`, and `C` the last `cache_control` block. If a 1-hour breakpoint misses and the final 5-minute breakpoint after it hits, `A`, `B` and `C` all fall on that final breakpoint. The entire cached prefix is then a cache read, with no write charge. Conversely, a `B` or `C` larger than `A` is necessarily a cache miss.